**We're on a Team-sized setup and want to script the channel cleanup that an owner does by hand in claude.ai. Is that possible with Claude Tag?**

It depends on your organization type. The Claude Tag API is available to Claude Enterprise organizations only, so any other kind of organization can't use it. The API is also in beta, and its beta header is `experimental-claude-tag-2026-10-21`.

For an Enterprise organization, the script will match the manual process. The API's channel removal operation performs the same removal that an organization owner performs in claude.ai. It deletes the Slack channel's data from Claude Tag, including its settings, sessions, and memory.